An oncology bioinformatician has no cell type labels yet, and his batch correction seems to erase real differences between tumor samples. He wants to account for the sequencing run with a lighter touch.

The troubleshooting guide of the scvi-tools skill, part of Anthropic's Bio-Research plugin, suggests a change at the setup step. When registering the dataset with `scvi.model.SCVI.setup_anndata`, pass the batch column through `categorical_covariate_keys=["batch"]` instead of through `batch_key`. The guide describes categorical covariates as less aggressive than `batch_key` and lists the switch as one way to counter over-correction, the problem where the model removes too much variation and biological signal is lost. The call also sets `layer="counts"`, since scvi-tools requires raw integer counts.

```python
scvi.model.SCVI.setup_anndata(
    adata,
    layer="counts",
    categorical_covariate_keys=["batch"]  # Less aggressive than batch_key
)
```